**Q: I can't find a workspace geo control anywhere on Claude Platform on AWS. Am I missing a permission?**

You aren't. Workspace geo, the setting for where data is stored at rest and where endpoint processing like code execution runs, simply isn't configurable on Claude Platform on AWS.

If you run Claude Managed Agents on that platform, the sessions use an effective workspace geo of `"us"`. That is also the only workspace geo currently available, so you aren't losing a choice that exists elsewhere.

Where model inference runs is a separate matter. The `inference_geo` parameter is available on Claude Platform on AWS for Claude 4.6 and later models, and accepts `"us"` or `"global"`.